**Q: We have a Slurm cluster with GPUs, so I figure we skip the single-machine setup for binder-gauntlet and start directly on the cluster. Fine?**

The Binder Gauntlet guide in Anthropic's anthropics/life-sciences repository says otherwise: complete Route A once first. Route A is Claude Code on a single GPU machine you control. The cluster option is Route B, in which Claude Code submits the GPU steps as batch jobs on your cluster. For Route B, run Claude Code somewhere the scheduler command works. On Slurm that means a login node where `sbatch` runs, and on Kubernetes it means a place where `kubectl` runs with a context for your cluster. You also need the image or environment described in `cluster/README.md` to be in place.